Suppose the agent that a multiagent Claude Managed Agents (beta) session runs hands a task, or a follow-up, to a second agent. The primary thread's stream records this as `agent.thread_message_sent`. A report or question coming back from another agent appears there as `agent.thread_message_received`. The same logic holds on other streams: direction is always judged from the thread on whose stream the event shows up.